Two colleagues at a manufacturer have different month-end headaches. The senior accountant has to produce the three core reports with last period beside this one. The close coordinator keeps a home-made checklist of who is waiting on whom. The Finance plugin for Claude Cowork has a separate skill for each of them.

For the accountant, `/financial-statements` generates an income statement, a balance sheet and a cash flow statement, with period-over-period comparison and variance analysis. For the coordinator, `/close-management` manages the month-end close process, covering task sequencing, dependencies and status tracking. Both skills arrive when the Finance plugin is added in Cowork. Where an admin manages plugins, the plugin may not be available to them yet.